**Q: We built our content calendar about a month ago and are only scheduling it now. I assume the social-content-engine skill in Anthropic's Small Business plugin catches dates that are already behind us?**

Yes, that check is one of its instructions. Before any post is staged, meaning queued for later rather than published, the social-content-engine skill tells Claude to compare each scheduled time against the current time, since every one must be in the future. The reason the skill gives is that calendars built weeks ago go stale quietly. When a date has passed, Claude is to surface it and let the owner choose, as in the skill's sample wording: "The Jul 8 post date has already passed. Skip it or move it?"